**Quick check: the Claude marketplace's Airtable plugin uses some third-party community MCP server, right?**

No. The Airtable plugin listed in the Claude plugin marketplace on claude.com bundles the official Airtable MCP server, and its listing says so in both the short summary and the longer description: "Bundles the official Airtable MCP server." The server comes packaged with the plugin. Alongside it, the listing describes the plugin as making Claude fluent in Airtable, which it spells out as creating bases and schema, working with records, and sharing UI for collaboration.